Asked to review a colleague's change to the Anthropic Terraform provider, an engineer needs a test for whether it hurts existing users. He isn't sure what to compare it with, since the branch it targets may hold work he has never seen in a release.

REVIEW.md in anthropics/terraform-provider-anthropic settles the comparison: treat the base branch, the one the pull request targets, as released. A provider must stay compatible with three things:

1. the configurations people wrote,
2. the state Terraform recorded for them under the old provider,
3. what an apply did.

A breaking change, by REVIEW.md's definition, is anything that makes one of those three work worse with a provider built from the head (the pull request's code) than with one built from the base. He therefore takes each of the three in turn and asks whether the head build handles it worse than the base build.